The release of Claude Sonnet 5.6 (`claude-sonnet-5-6`) on December 21, 2026, brought two behavior differences from Claude Sonnet 5.5. First, thinking is always on, so code that turns thinking off can break on Claude Sonnet 5.6. Second, the default effort, meaning the level used when a request doesn't set one, is `medium`, where Claude Sonnet 5.5 defaults to `high`. Anthropic advised developers who relied on the `high` default to test several levels and set one explicitly.